# Review briefing: a Zoom Scribe microphone demo before it ships

This briefing covers what a reviewer can check in a browser app that transcribes microphone audio with Zoom's Scribe API. The standards come from the Scribe skill in the partner-built Zoom plugin for Claude, in the anthropics/knowledge-work-plugins repository.

**Credentials.** The skill reports that Zoom's AI Services pages currently use inconsistent names: `API key` / `API secret`, `SDK key` / `SDK secret`, and `Build platform credentials`. All are to be treated as the Build-platform JWT issuer/secret pair used to sign Scribe requests. Someone should verify the exact labels in the current portal UI before shipping.

**Mode.** Fast mode (`POST /transcribe`) is the recommended mode for pseudo-streaming, the sending of short microphone chunks from a browser UI. Its other recommended uses are a single uploaded file, latency mattering more than throughput, and manageable file size and duration.

**Architecture.** Because Scribe is file-oriented, the app should make repeated short uploads and hold no long-lived stream. The expected flow records with `MediaRecorder`, flushes short chunks to the backend, submits each through the async fast-mode wrapper, polls by request ID, and appends transcript chunks in order.

**Tuning.** The recommended start is 5-second chunks, with 5-10 seconds acceptable, and 2-3 chunks in flight concurrently.

**Fit.** The skill warns that pseudo-streaming over file uploads is not the preferred production design for live audio capture and suits only a lightweight browser demo or rough incremental transcript. It should be avoided if the app needs stable low-latency live transcription, lower overhead, or stronger continuity across utterances. True live media streams, low-latency server ingest and continuous in-meeting audio belong on `rtms`.